**A received message with no sender name on a workflow run thread**

While reading a run thread's events in Claude Managed Agents (beta), you may find that the earliest incoming message has no `from_agent_name` and lists the primary thread's ID in `from_session_thread_id`. That message is the prompt produced by the workflow, the program that the primary thread's agent writes and the server executes during a workflow run. It is the first `agent.thread_message_received` on each of the run's threads. Avoid extracting values from its text, because the API makes no promise about what the text says.